**Thinking has to stay off in our Claude Opus 5 setup; that decision isn't mine. Do I need separate fixes for text-only tool calls and for leaked tags?**

One instruction mitigates both artifacts that Claude Opus 5 occasionally shows with thinking disabled: tool calls written as text where a `tool_use` block should be, and internal XML tags in the visible reply.

```text
When you use a tool, you may say a brief sentence first. If no tool can express what the user asked for, say so instead of guessing. Do not include internal or system XML tags in your response.
```

The first sentence gives the model permission to speak before a call. The second offers an option other than forcing a call when no tool fits. The third bans internal tags in general terms, which works better than naming thinking tags.